Writing a thin HTTP wrapper for his agency's internal tools, Dele has to decide which header fields the function that removes a memory store should expose, and whether callers must always fill them in.

For the Claude API's beta Delete a Memory Store endpoint on Amazon Bedrock (`DELETE /anthropic/v1/memory_stores/{memory_store_id}`), two headers are listed, and both are optional. The first, `anthropic-version`, is a string. The second, `anthropic-beta`, is an array of AnthropicBeta values, so the wrapper should accept a list for it rather than a single string. Dele can model both as optional arguments. Anthropic's example request does send both:

```bash
-H 'anthropic-version: 2026-10-21' \
-H 'anthropic-beta: managed-agents-2026-04-01'
```

He also adds a confirmation step to the wrapper, because removing a store can't be undone.